No extra round of user interaction is needed for one class of Claude API tools, because Claude runs them internally and folds what they return straight into its response. Even a failure comes back without your code reporting it: if a web search runs into network trouble, the API returns the error within the tool's result block. Tools that behave this way are server tools, as opposed to client tools, which your code runs.